Look for `organization_level_scoped_api_key_required` in `error.details.error_code` when the Claude Tag API (beta, Claude Enterprise organizations only) answers `403` with this message:

```text
this API takes a scoped API key that is bound at the organization level
```

The code says that what the request sent isn't an Enterprise Admin API key belonging to the organization as a whole. The fix is a different key, and the organization's primary owner is the person to ask for it.